Heartbeats in Zoom RTMS are keep-alive exchanges that the client must answer while a media stream is running. A message with `msg_type` 12 is the request, and the client replies with `msg_type` 13. The RTMS lifecycle guide in the Zoom plugin for Claude shows the reply on the signaling WebSocket, echoing the timestamp of the parsed incoming message `msg`:

```javascript
case 12:  // Keep alive request
  signalingWs.send(JSON.stringify({
    msg_type: 13,
    timestamp: msg.timestamp
  }));
  break;
```